A high school teacher unzips his Claude data export hoping to find the text of the quizzes he made as artifacts. He finds a list of titles and links. A colleague says her export contained full quiz text, which confuses him further.

A Claude data export lists artifacts with a link to each one. The list can also carry details such as title, description, type, dates, view counts, and how many people an artifact is shared with. It omits the artifacts' text, files, comments, and earlier versions, as well as files uploaded to artifacts.

Both teachers can be right, because this change is rolling out. Until it reaches a given user, that person's export may still include artifacts' contents. To save a quiz, he opens the artifact and exports or downloads it, if that's available.